**`null` at two levels of `multiagent`**

`null` has a scope that depends on where it appears in an update to a Claude Managed Agents (beta) agent. As the value of `multiagent` itself, it clears the entire block. As the value of one setting inside the block, it resets only that setting to its default. Python writes `null` as `None`:

```python
# Clears the whole block
client.beta.agents.update(agent.id, multiagent=None)

# Resets only workflows to its default
client.beta.agents.update(
    agent.id,
    multiagent={"type": "multiagent_20261001", "workflows": None},
)
```